**OBF, ZAK and On Behalf tokens in `JoinParam`**

The App Privilege Token (OBF), the ZAK Token and the On Behalf Token are the three ways to authorize a Zoom Meeting SDK for Linux app, each set in `JoinParam`, the join parameters. OBF goes in `app_privilege_token` and is recommended for bots. ZAK, the Zoom Access Key, goes in `userZAK`. The On Behalf Token goes in `onBehalfToken` and is for specific use cases. The Zoom plugin's Linux guide states that beginning March 2, 2026, apps joining meetings outside their account must be authorized with one of them.